Everything went smoothly for the maker of a pub-trivia question generator until the last click. She completed the Claude Console form asking for more capacity, pressed **Send request**, and got an error.

For Claude Platform on AWS, start with IAM. Sending the **Request higher limits** form requires the signed-in principal to hold `aws-external-anthropic:CreateAccountRateLimitIncreaseRequest`, a separate action from `aws-external-anthropic:ListAccountRateLimitIncreaseRequests`, which only makes the button visible. Without the create action, the form shows an error on sending.

If both actions are already granted, look at the organization's settings. An organization with HIPAA readiness enabled, a Zero Data Retention (ZDR) arrangement, or customer-managed encryption keys (CMEK) turned on can't use the form and may see the error anyway. In that case, the details from the form go to the Anthropic account representative or to Anthropic support at support.claude.com.